The pricing-promotions skill, part of the merchant agent in Anthropic's anthropics/commerce-agents repository, sets the basis for a date-bound recommendation. Claude is told to anchor it on occupancy or sell-through pace for the dates in question rather than on a season average. The recommendation is given per date range or tier, each with the dates or days-out figure that drives it. Ranges that the pace does not support are left alone.